# Access audit worksheet for self-hosted Claude Managed Agents before 0.20.0

Answer each question against the running configuration. Questions 1 through 5 apply to upgrades from 0.17.0 or earlier, and question 6 to upgrades from 0.16.0 or earlier. The issuer is the identity provider named by `issuer_url`.

**1. Is the server API key still `<pick-a-strong-server-api-key>`?** That sample value is publicly known, and 0.20.0 won't start with it. Replace it.

**2. Does everyone receive `admin`?** Check `default_role` and group patterns such as `*`. A blanket grant blocks startup, so limit `admin` to named groups. Warn the people who lose it: a caller with a lower role sees only what that caller created.

**3. Does any identity or secret address use plain HTTP?** An `issuer_url` beginning with `http://` has to move to HTTPS. A secret manager address needs `https://` too, including where it's set in a variable such as `AWS_ENDPOINT_URL`. Either one stops 0.20.0 from starting.

**4. Do other organizations use the same issuer?** Google and GitHub Actions are examples. Limit who gets a role. Otherwise the server might not start, or strangers might be able to sign in.

**5. Does another service verify agent tokens?** Update its rules for the new claims. A deny rule written on `sub` lets tokens through until you do.

**6. Does a URL contain an `@` after the host?** The server doesn't start with one. For an `issuer_url`, ask the identity provider for an address that has no `@`. In the server's `ANTHROPIC_BASE_URL`, its AWS endpoint, or a credential profile's `base_url`, write the character as `%40`.

Questions 4 and 5 deserve a second reviewer, because a successful startup doesn't prove that either gap is closed.